# What Claude Science is

Claude Science is a collection of plugins and interactive viewers that work inside Claude. With it, a researcher analyzes data, searches the literature, and explores results within a chat. It used to be a standalone desktop app. That app has closed, Claude Science has moved into Claude, and anyone who used the old app can add their work to Claude at claude.ai/move-claude-science.

## The two plugin sets

The plugins come in two sets, and a user adds one or both.

**Claude Science: Research and analysis** is the **Claude Science** plugin itself. It suits any field of research, and its skills let a user analyze data, check papers, and make figures with Claude. Running an analysis requires this set.

**Claude Science: Life sciences** holds plugins for genetics, proteins, drug research, and other life sciences fields. It also links Claude to research databases, among them PubMed, bioRxiv, ChEMBL, and Clinical Trials. Life sciences depends on Research and analysis and can't be used without it, so a geneticist needs both sets, while a researcher in another field can work with Research and analysis alone.

## Devices

The plugins are added on a computer. Once they are in place, Claude Science also works in chats on a phone or tablet. The interactive viewers are the exception: to explore results in one of them, the user opens the chat on a computer.